While writing a reusable shell helper, an engineer at a 3D-printing bureau needs to tell her tooling whose signature counts as genuine for the software linking Claude to the print queue.

For MCP tunnel releases in Claude Enterprise, verification runs with cosign 3 or later and two flags, one for the signing identity and one for the OIDC issuer:

```bash
set -- \
  --certificate-identity-regexp '^https://github\.com/anthropics/(mcp-gateway|tunnel)/\.github/workflows/publish\.yml@refs/heads/main$' \
  --certificate-oidc-issuer https://token.actions.githubusercontent.com
```

She passes both flags, as `"$@"`, to `cosign verify` and to `cosign verify-attestation --type slsaprovenance1` for the Helm chart, the `tunnel-gateway` image and the `tunnel-client` image. The identity pattern is not guaranteed to stay the same. If the signing identity changes, the MCP tunnel releases page gives the new value for `--certificate-identity-regexp`, so her helper should make that pattern easy to update from that page.